**Listing files on Claude Platform on AWS**

*We run Claude Platform on AWS. I tried reusing my `api.anthropic.com` curl command with a bearer key to list files. What should the request look like instead?*

Change both the host and the authentication. Call the regional endpoint, sign the request with AWS SigV4 using your AWS credentials, and add the session token and workspace headers:

```bash
curl https://aws-external-anthropic.$AWS_REGION.api.aws/v1/files \
    -H 'anthropic-version: 2026-10-21' \
    --aws-sigv4 "aws:amz:$AWS_REGION:aws-external-anthropic" \
    --user "$AWS_ACCESS_KEY_ID:$AWS_SECRET_ACCESS_KEY" \
    -H "x-amz-security-token: $AWS_SESSION_TOKEN" \
    -H "anthropic-workspace-id: $ANTHROPIC_AWS_WORKSPACE_ID"
```

The path is still `/v1/files`, the List Files endpoint. The region appears twice, in the hostname and in the `--aws-sigv4` value, and your workspace ID goes in `anthropic-workspace-id`.